**Reading Anthropic's enforcement standing for an end customer**

A platform that registers its end customers as user profiles in the Claude API can see where each profile stands under Anthropic's enforcement. The status is one of `unrestricted`, `pending`, `restricted` or `banned`. Code that handles it needs a fallback case, since further values may be added, and the rule for an unfamiliar value is to treat it as `restricted`. The type that carries this status is named `UserProfileEnforcementStatus`.

```
"unrestricted"
"pending"
"restricted"
"banned"
```